**I'm new to the Anthropic Terraform provider. My plan is to run `terraform apply` for `anthropic_beta_external_storage` first and sort out the bucket permissions afterwards. Will that work?**

That order will fail. When Terraform creates an `anthropic_beta_external_storage` resource, it also activates the storage, and activation is the moment Anthropic checks your bucket. So the bucket, and Anthropic's access to it, have to be in place before you apply. If one of the checks does not pass, the apply fails and prints the checks that failed. The next apply then replaces the storage. Set up the bucket in your cloud account, grant Anthropic access, and only then create the resource.